**Q: What does a protocol need to say about breaking the blind if it follows the NIH-FDA clinical trial protocol template?**

Section 6.3 of the template, which comes with the clinical-trial-protocol skill in Anthropic's anthropics/healthcare GitHub repository, sets out several items. Discuss plans for maintaining the trial's randomization codes and appropriate blinding. Give the timing and procedures for both planned and unplanned breaking of those codes. State when unblinding may occur and who may unblind, and provide the criteria for breaking the study blind or a participant code. Discuss the circumstances in which the blind would be broken for one individual or for all participants, with serious adverse events (SAEs) as the template's example. Finally, indicate to whom intentional and unintentional breaking of the blind should be reported.